Product and engineering teams receiving the results of an AI impact assessment get a list of conditions, each with someone accountable and a deadline. A line reading "add oversight" does not meet that bar. A line requiring a human review step ahead of any automated email, assigned to the product lead and due before launch, does. This handoff format is specified by the aia-generation skill in the ai-governance-legal plugin of Anthropic's claude-for-legal repository.